**Q: Keyboard user here. In Cowork, Enter no longer confirms deleting a scheduled task, and Tab lands on Deny on website permission cards. Intentional?**

Yes, both came with Claude Desktop v6.6395.0 (2026-11-17).

On the Cowork card where Claude asks to delete a scheduled task, Delete needs a click instead of Enter. That card also gained a warning that sessions the task started may be removed too.

On Cowork's website permission cards, the release reordered the buttons: Deny appears first and the main Allow button appears last. As a result, the first button that Tab reaches is Deny, so check which button has focus before you confirm.